**Q: My workflow runs the validate-plugins action from anthropics/claude-plugins-community. What can later steps read from it?**

The `validate-plugins` composite GitHub action, which runs CI validation for Claude plugin marketplace repositories, exposes five outputs. Three of them are JSON arrays that describe what changed: `changed-entries` holds entry names, `changed-external` holds objects of the form `{name, source, strict}`, and `changed-folders` holds folder paths. The fourth, `result`, carries the verdict as either `pass` or `fail`. The fifth, `report-path`, gives the path to the markdown report. A later step that only needs the verdict reads `result`, and a step that wants the written report finds it through `report-path`.